**Q: Hi! I'm piecing together the history of binary data and file handling in Anthropic's Python library for a write-up. Was there an early release that did a lot of that at once?**

There was: version 0.6.0 of the Anthropic Python SDK (anthropic-sdk-python), released on 2023-11-08. On the response side, the client began allowing binary returns and added support for passing a chunk size for binary responses. On the request side, the release improved file upload types and added support for passing BaseModels to request params at runtime. All four were client features in that one release. For your write-up, 0.6.0 came after 0.5.0 (2023-10-18) and a week before 0.7.0 (2023-11-15), and it predated the Messages endpoint, which was added in 0.8.0.